**`regenerate_signing_secret` for organization webhook endpoints**

Regenerate Organization Webhook Endpoint Signing Secret is an operation in the Claude API's beta Organization endpoints that replaces the signing secret of one organization webhook endpoint.

```
POST /v1/organizations/webhooks/{webhook_endpoint_id}/regenerate_signing_secret
```

Two consequences come with the call. The old secret stops working immediately, and the new secret is returned only in the response to this request.